**My C# code can't find `workers_polling` on the stats object**

*I copied field names from a JSON sample of the self-hosted Managed Agents queue stats.*

Several SDKs rename the fields returned by the beta endpoint `GET /v1/environments/{environment_id}/work/stats`. C# capitalizes them, as Go does:

| JSON | C#, Go | Java, PHP |
| --- | --- | --- |
| `oldest_queued_at` | `OldestQueuedAt` | `oldestQueuedAt` |
| `workers_polling` | `WorkersPolling` | `workersPolling` |

The other two fields, `depth` and `pending`, become `Depth` and `Pending` in C# and Go. So after calling `client.Beta.Environments.Work.Stats()` in C#, read `WorkersPolling` for the number of workers that polled in the last 30 seconds, and `Depth` for the items waiting to be claimed.